**Shorter answers for one person, diagrams for another**

Two colleagues share a complaint about retyping. Lena, a backend developer, ends most prompts in Claude Code with "keep it short." Omar, a systems architect, begins his with "draw me a diagram first."

Both are describing an output style, a set of instructions that fixes Claude's role, tone and response format for a whole session. Claude Code includes built-in output styles, and you can also write your own custom one.

Lena's need is already covered: the built-in Concise style gives shorter responses, so she switches to it. Omar writes a custom style that answers every question with a diagram first. Only one style is active at a time, and either of them can switch to another whenever the work changes.